A product manager doubts that rewording a prompt is worth an engineer's afternoon. Her fitness app's Claude feature gives mediocre answers, and she wants a number before she approves the work.

One measured result comes from Claude Academy's Claude with Google Cloud's Vertex AI course. A prompt asked Claude for a one-day meal plan for an athlete, and adding guidelines raised its evaluation score from 3.92 to 7.86, more than double the starting value.

Guidelines here means a numbered list of qualities the output should have. The six that were added asked for an accurate daily calorie amount, protein, fat and carb amounts, meal timing, only foods that fit the restrictions, portion sizes in grams, and a budget-friendly plan if budget was mentioned. The scores belong to that one test prompt, but her engineer can try the same technique by listing what a good answer must contain.